Priya runs a small event-planning business and wants the assistant she uses in Claude to handle correspondence with venues from an address of its own, separate from her personal mailbox. AgentMail, listed in the Claude marketplace as a connector under the tagline "Email inboxes for AI agents," is built for this. It gives AI agents their own email inboxes. Through the connector, an agent, or Priya herself working in Claude, can create a dedicated inbox on the fly. From that inbox the agent can send, receive, reply to and forward email, with full thread context, drafts and attachments available. All of it happens through tool calls, meaning the agent invokes the connector's functions directly. Priya's first step is the "Add to Claude" button on the AgentMail listing.